"Your own certificates" is the term for the first two of three certificate options for a Claude Enterprise MCP tunnel, and neither uses a setup token. With your own server certificate, chosen when the certificate authority (CA) key must stay out of the deployment, you create a dedicated CA and issue and renew the certificate. With your own CA, chosen when the deployment can't have a setup token or reach `api.anthropic.com`, you create the CA and its key is in the deployment. The third option, a setup token, also leaves the key there. Pick the first option that fits.